**Size and naming obstacles when moving a Claude Design project**

The per-file ceiling for a project moving from standalone Claude Design to Claude is 32 MB. A name clash also matters: if a file and a folder are called the same thing, the project stays put until you rename or delete the file. For a project that's too large, some files in the uploads folder may be identical to others that are moving and can be left out. The list marks these as "Duplicate."